**The user only typed "thanks," no tool traffic in this turn, and I get `only when the call's tool is a custom tool that the request defines`. How?**

The new turn isn't the problem. An old result with `status: "running"` is still in `messages`, and the Claude Messages API requires that call's tool to be defined as a custom tool for as long as that result stays there, even after the call has ended.

Read the path at the start of the error. `messages.2.content.0`, for instance, is the first block of the third message, and it points to the running result. If you removed that custom tool's definition, restore it and keep it in later requests. Deleting only the call's late result doesn't help, since the running result needs the definition too.